**What does the user see when my checkout script breaks?**

*I left `set -x` in my Claude Code self-hosted runner's `checkout` hook for debugging. That output only goes to my logs, right?*

Not when the hook fails, so remove `set -x` before deploying. For a repository the session pushes results to, the runner fails the session if this clone-replacing hook exits 0 without a usable checkout or exits non-zero with any status besides `108` (the refusal code). On a non-zero exit, the user sees the tail of the script's stderr. Never print secrets there. Make the reason one short line, write it last, then exit:

```bash
echo "mirror unreachable" >&2
exit 1
```

Self-hosted environments are in public beta on Team and Enterprise plans.